**Does the Anthropic Go client need a key passed in?**

*I assumed `anthropic.NewClient()` would be useless unless I pasted my API key into the code. Is that so?*

That assumption is wrong. Called with no arguments, the constructor in the Anthropic Go SDK (`github.com/anthropics/anthropic-sdk-go/v2`) finds credentials in your environment:

```go
client := anthropic.NewClient()
```

It can resolve them from any of three places: the `ANTHROPIC_API_KEY` environment variable, the `ANTHROPIC_AUTH_TOKEN` environment variable, or a profile created by running `ant auth login` on the CLI. For local development, including work on Claude Managed Agents, this zero-argument form is the preferred choice, and hardcoding a key is discouraged. An explicit option, `option.WithAPIKey`, exists for when a specific key has to be injected.